Two days before launch, a veterinary clinic's appointment assistant has been tried exactly once: someone typed "book a checkup for my dog on Monday," the booking function fired, and the feature was marked done.

One successful run covers one scenario. Developers building tool use with the Claude API should test tool interactions, which means verifying that Claude uses the tools correctly in various scenarios. A tool here is a function defined by a name, a description and an input schema, which Claude decides when to call.

The clinic's developer can write out a range of conversations: a request missing the date, a rescheduling that involves two tools, a question about opening hours that calls for no booking, a slot that is already taken. For each one, the check is whether Claude picked the right tool, supplied sensible inputs, and adapted after an error message. Wrong choices suggest revisiting tool names, descriptions or count.